Speed was Anthropic's stated reason for the model it first chose for spoken conversations with Claude, and the company later acknowledged a tradeoff: exchanges were fast but did not always go deep. That model was Claude Haiku. Before July 23, 2026, it was the sole model on which Claude's voice mode ran, with neither Claude Opus nor Claude Sonnet offered there.